**Apply settings from your organization?** is the Claude Desktop dialog that asks for user consent to the configuration delivered by a bootstrap server, the HTTPS endpoint an organization hosts to return each user's settings. While it is showing, the whole bootstrap response is waiting for that consent, and none of it has been applied yet. This differs from the case where individual keys are dropped, which the desktop log, `main.log`, records along with the reason.